The script that checked a Claude-powered bike-repair advice bot lived on one mechanic-turned-developer's desktop. When the shop rewrote the prompt six months later, nobody could find the script, and nobody could say whether the answers had improved.

What she had built was an eval: a set of example inputs, a way to run the app on each one, and a way to grade each output. The claude-api skill's `/claude-api build-eval` command builds one through an interview and finishes by asking whether to commit it. Committing is the recommended answer, because an eval is only useful if it can be run again on the next model, on next quarter's traffic, or after the next prompt rewrite. "Don't commit" is also offered, but it suits only a one-off eval that nobody plans to rerun. A shop that keeps editing its prompt should commit.